Anyone looking for executable code that shows how to evaluate an agent's speed on the Claude API can find it in the Claude Cookbook. One notebook there takes a sample agent and constructs an evaluation of its latency, meaning the delay between a prompt going in and the model's output coming back. The notebook goes by the name "latency optimization on the Claude API", and its address is https://platform.claude.com/cookbook/latency-optimization-latency-optimization.